# Code review: connecting a GitHub MCP server to a managed agent

The change under review creates an agent in Claude Managed Agents (beta) with the Python SDK. It attaches an MCP toolset, meaning the tools that an MCP server provides.

```python
agent = client.beta.agents.create(
    name="Dev Assistant",
    model="claude-opus-5-6",
    mcp_servers=[
        {"type": "url", "name": "github", "url": "https://mcp.example.com/github"},
    ],
    tools=[
        {"type": "agent_toolset_20260401"},
        {
            "type": "mcp_toolset",
            "mcp_server_name": "github",
            "default_config": {
                "permission_policy": {"type": "always_allow"},
            },
        },
    ],
)
```

**Names line up.** `mcp_server_name` has to match the `name` of a server in the `mcp_servers` array. Both are `"github"`, so the pairing is correct. Anyone who renames the server must edit both places.

**The MCP policy deserves a second look.** A permission policy controls which tool calls can run, and `always_allow` lets these tools run without confirmation. Use it only for an MCP server that you trust. Please confirm that the team trusts this one.

**The policy's reach can grow.** Setting `default_config.permission_policy` on an `mcp_toolset` entry covers the server's tools, including any that it adds later. A tool that appears on the server next month also runs unchecked.

**The agent toolset has an implicit policy.** The entry `{"type": "agent_toolset_20260401"}` omits the optional `default_config`. On the Claude API, the toolset is then enabled with `always_allow`.

**If a person has to sign off on each MCP call,** change that policy to `{"type": "always_ask"}`. Switching to `auto` would not be enough, since `auto` can run a call without approval.